For programmatic tool calling, the HIPAA status on Claude Platform is "Not eligible". The feature has Claude write code that invokes your tools inside a code execution container, and it is used through the Messages API. The status applies to `/v1/messages` with the `code_execution` tool. Its zero data retention status is also "Not eligible", with container data retained for up to 30 days.